The support listing for the Managed Agents API is identical on three platforms: the Claude API, Claude Platform on AWS, and Claude Models on Google Cloud (Anthropic managed). On each one the status is beta and the model coverage is listed as all models. This is the API that provides cloud sandboxes, the isolated containers in which Claude Managed Agents sessions run when they use a `type: cloud` environment.